**Q: I keep seeing the term "Covered Models" from Anthropic. Can my organization use them with zero data retention switched on?**

Only with express authorization. Covered Models are a category of Anthropic models that require 30-day data retention. They aren't available when zero data retention (ZDR) is enabled, unless Anthropic has expressly authorized that for your specific organization. So a commercial customer running with ZDR should expect Covered Models to be unavailable without that authorization. The same rule shows up in Claude Code: it can't use Covered Models while your organization has ZDR for Claude Code, again unless Anthropic has expressly authorized it for your organization.